`onJoinConfirm` and `onLeave` are the two `@zoom/rtms` client callbacks used for error handling in the partner-built Zoom plugin's RTMS SDK quickstart (anthropics/knowledge-work-plugins). Each receives a `reason`. In `onJoinConfirm`, any reason other than 0 is treated as a failed join. In `onLeave`, the app removes the stream's client from its `clients` map and may optionally reconnect 2000 ms after an unexpected disconnect. The example leaves the disconnect reason as a placeholder comment.

```javascript
client.onJoinConfirm((reason) => {
  if (reason !== 0) {
    console.error(`Join failed with reason: ${reason}`);
  }
});

client.onLeave((reason) => {
  clients.delete(streamId);
  if (reason === /* unexpected disconnect */) {
    setTimeout(() => reconnect(), 2000);
  }
});
```